A university research assistant already has a script that turns finished Zoom recordings into text overnight. Her supervisor now wants the words available while a seminar is still under way, and she assumes a few tweaks to the script will do it.

The `/build-zoom-bot` skill in the partner-built Zoom plugin for Claude, part of Anthropic's `anthropics/knowledge-work-plugins` repository, warns against that assumption. Among its common mistakes in building Zoom bots, it lists "Treating batch transcription and live media as the same workflow."

Her overnight script is batch transcription, since it works on recordings after the fact. The supervisor's request involves live media, which is handled while the meeting runs. She should plan the live version as its own workflow. The skill covers real-time media and transcript handling, and it routes bot projects to Zoom's Meeting SDK and RTMS as the core implementation path.